**Is a thinking block with no text junk?**

*Experienced with the Claude API, new to thinking. My storage layer treats empty strings as missing data and drops those records. Some thinking blocks have empty text. Safe to let them go before the next turn?*

No, keep them. A thinking block with empty text is still valid as long as it has a signature, and it goes back to the Claude API like any other block. Empty text is routine: many models default to a `display` of `"omitted"`, which returns only the signature.

Dropping blocks carries a risk. A thinking block that is edited, reordered, or dropped from a run of blocks produces a 400 `invalid_request_error`. Exempt these blocks from your cleanup rule, store the whole signature, and return each assistant turn exactly as it came.